**Which registry do I pull the prebuilt self-hosted Claude Managed Agents images from for a Kubernetes install?**

You build the three images yourself and push them to a registry your cluster can pull from. Work from the top directory of the release archive (access comes through your Anthropic account team). Set `PLATFORM` to your nodes' architecture and `TAG` to the release version, which follows the `v` in the archive's name. Both Helm charts, `cma-server` and `cma-sandboxes`, expect that version as the image tag. Replace these example values with yours:

```bash
REGISTRY=us-docker.pkg.dev/my-project/cma
TAG=1.2.3
PLATFORM=linux/amd64

docker buildx build --platform "$PLATFORM" -f kubernetes/server/Dockerfile -t "$REGISTRY/cma-server-image:$TAG" --push .
docker buildx build --platform "$PLATFORM" -f kubernetes/dispatcher/Dockerfile -t "$REGISTRY/cma-dispatcher:$TAG" --push .
docker buildx build --platform "$PLATFORM" -t "$REGISTRY/cma-sandbox:$TAG" --push kubernetes/sandbox
```

The sandbox build uses `kubernetes/sandbox` as its context, while the other two use `.`.